**`UnidentifiedImageError`, lost formatting and no slide copy**

An `UnidentifiedImageError` from `add_picture` means the image is in a format the library cannot read, and Anthropic's pptx skill notes that SVG and EMF, common in template art, trigger it. Styling that disappears after `text_frame.text = "..."` has a related origin: the assignment reduces the paragraph to one unstyled run, whereas setting `run.text` keeps the formatting. There is also no way to copy an existing slide, as new slides come only from `add_slide(layout)`. The skill lists all three as limits of `python-pptx`.